Model coverage separates the two AWS options for a company that offers Enterprise Frontier Safeguards (EFS) to customers it serves with Claude. Both are Messages API betas of EFS for customer traffic. One of them, Amazon Bedrock (bedrock-runtime), names just three models, Claude Fable 5, Claude Fable 5.1 and Claude Fable 5.2. The other has the entry "All models", and that platform is Claude Platform on AWS.